**Q: Should I turn on tool search for everything? I've got a dozen small tools.**

Probably not at that size. Tool search with `defer_loading` on the Claude API defers tool schemas behind a search step, which reduces cost when you have many or heavy schemas. Under roughly 10K schema tokens, the search step is just overhead. The Claude Cookbook cost-optimization guide (August 2026) tested it on an agent whose schemas totaled a few hundred tokens. With nothing worth deferring, cost per task rose from about $0.050 to about $0.054 on Sonnet at medium effort. Count your schema tokens first, and keep in mind that deferral also adds latency.